The site list behind a ski conditions tracker includes an Alpine resort whose web address contains an umlaut. That entry worked in the developer's one-shot API calls, yet creating an agent with the same list is refused.

The two products treat such names differently. On the Messages API, the web tools accept Unicode domain entries while recommending against them. Claude Managed Agents (beta, header `managed-agents-2026-04-01`) is stricter: each domain in `allowed_domains` or `blocked_domains` for `web_search` or `web_fetch` must be ASCII. A format violation returns a 400 `invalid_request_error`, and the message names the list and the zero-based position of the offending domain.

To keep the resort on the list, the developer converts its internationalized name to Punycode, the ASCII form that begins with `xn--`, and submits that spelling in place of the original.